Dagster+ MCP, a plugin in the Claude marketplace, gives Claude access to two kinds of information from a Dagster+ deployment: run logs and Insights. According to the plugin's listing, this access helps users trace failures and spot trends. It forms the investigative half of the plugin, which also lets users act on the deployment once they have found something.